**Ordinary and expedited orders compared in StockPilot's `supplier-selection` skill**

Anthropic's StockPilot workshop includes a skill named `supplier-selection`, which tells Claude how to choose a supplier for a purchase order. It has two paths, and a flag from another skill, `reorder-policy`, decides which one applies.

| | Ordinary order | Expedited order |
|---|---|---|
| Trigger | No expedite flag | `reorder-policy` flagged **expedite** |
| Role of the score | Highest score is picked | Score is ignored |
| Deciding measure | Weighted price, lead time and reliability | Lowest `lead_time_days` |
| Quantity condition in the rule | None in the scoring formula | `min_order_qty` ≤ the target order quantity |

On the ordinary path, equal scores are resolved by a stated sequence. The lower `unit_price` wins first. If prices also match, the lower `lead_time_days` wins, and alphabetical order of `supplier_id` is the last resort.

Lead time itself depends partly on the destination, so the skill adds guidance for the workshop's simulated warehouses. WH-WEST (Reno) is far from the east-coast distribution centers that most suppliers ship from, and the rule of thumb is to add +2 days to the catalog figure unless a supplier note says otherwise. WH-EAST (Carlisle) has a two-shift receiving dock, which the skill calls the best destination for an expedited order that needs same-day inbound scheduling.

For its output, the skill has Claude return a JSON object holding `supplier_id`, `unit_price`, `lead_time_days` and `score`, as in its example `{"supplier_id": "SUP-03", "unit_price": 21.40, "lead_time_days": 7, "score": 0.81}`. Claude then uses that `supplier_id` when it creates the purchase order.